**Does `tunnel.tokenVersion` have to be an incrementing number?**

*Helm MCP tunnel on Claude Enterprise. A secrets tool manages our connect token, and we're replacing a leaked one.*

Any new value works, since changing it is how you restart the pods. The order around it matters more:

1. Have the secrets tool write the new connect token into the existing Secret, and confirm that the Secret holds it.
2. Change `tunnel.tokenVersion` and apply the change.
3. Wait until no old pod is left and each new pod is Ready. A Ready pod is connected to Anthropic.

Keep the existing Secret throughout, and never write the leaked token back into it.